Claude already reaches an online retailer's token server from the support team's channels. Now the warehouse team wants the same access, so an admin tries entering the server's address a second time for them.

Claude Tag stops this in the **Connect an authorization server** dialog under **Federated agent access**, with the message "This token endpoint is already connected. Manage it from the Authorization servers section." A server with that token endpoint is already connected in one of the organization's bundles, and an authorization server can be connected only once. The dialog runs this check before it registers anything.

A second connection isn't needed. To use the server in more channels, the admin applies the bundle that holds its connection in more places, here the warehouse team's channels. Changing federated connections requires an organization Owner or an admin with full Claude Tag management permission.